Deid is a plugin listed in the Claude plugin marketplace. It gives Claude the text of a document in which names and other personal information have been replaced by placeholders, meaning stand-in markers for the removed details. That substitution happens on the user's own computer. When Claude answers, the original information is put back into the answer, and this step also happens on the user's computer. The plugin has one stated requirement: the Deid application, running on a Mac.